A front-end developer, Malik, had Claude Code running his dev server in the background, with a monitor watching it. He ended the session on Friday, picked it up on Monday, and the browser couldn't reach the site.

He had resumed with:

```text
claude --continue
```

Neither `claude --continue` nor `claude --resume` restarts the background Bash commands and monitors that were running when the session ended. They differ in this from tasks scheduled with the `CronCreate` tool, which Claude Code does restore unless they have expired or their one-time moment has passed. Seeing a scheduled check come back is no sign that the server did.

The fix is a plain request. For each background command or monitor Malik still needs, he asks Claude to start it again, for example "start the dev server in the background again".